The `Cannot switch renderers in this session` error in Claude Code is resolved from a different session. Start one without the restrictions named in the message's parentheses, then run the command there:

```text
/tui fullscreen
```

To switch back, use `/tui default` in place of it. Claude Code saves the `tui` setting from that unrestricted session, which means every later session switches renderers too.